Managed Agents async tools, the Claude Platform option under which an agent keeps going while its tool calls run, are a good fit for new sessions and new deployments. Two situations in application design call for leaving them off. One is a workflow in which all work must stop while a person decides, because with async tools an approval pauses only its own call. The other is a client that already exists, since async tools change how a client must answer calls.